**Q: In a Zoom Video SDK for Web session, how do I find out who is sharing their screen, and how do I restrict sharing?**

The Stream object, obtained from `getMediaStream()` after joining, covers both needs. For state, `getActiveShareUserId()` returns the sharer's user ID as a number, `getShareUserList()` returns the sharers as `Participant[]`, and `getShareStatus()` returns a `ShareStatus`, an enum with three string values. For control, `setSharePrivilege(privilege)` sets the share privilege, and `lockShare(isLocked)` locks sharing. The API reference in the partner-built Zoom plugin marks `lockShare` as a host method.

```typescript
enum ShareStatus {
  Sharing = 'Sharing',
  Paused = 'Paused',
  End = 'End'
}

const sharerId = stream.getActiveShareUserId(); // number
stream.lockShare(true); // host
```